In the **Submit connectors for review** dialog box of the Claude Console, you select up to 10 connectors whose servers use the OAuth app's client ID. It opens when you click **Submit for review** under **Connectors** on the app's **Settings** tab, and it requests Anthropic's review of sign-up from your connector (Signing in with Claude beta). Switch to your organization's default workspace first, because a request from another workspace fails. The Console might also let you submit connectors with the app's own review. Some changes and data settings block or cancel a request.